**Four mood tiers and the table they depend on**

Sunny, partly_cloudy, overcast and stormy are the mood tiers to which Anthropic's oncall-kit maps two base signals, using boundaries a human sets. If that tier-boundary table is missing from `ONCALL.md`, the kit's policy file, the weather skill will not run. A team that wants the feature also records cadence targets and a report-page binding, after the `oncall-setup` skill has shown it the cost anchor from `templates/routines.md`. The feature is the weather report, which is skipped unless the team opts in.